**Q: We're about to switch on Claude Tag, and I'm wondering who's allowed to call on Claude. Everyone? Can I narrow that down?**

By default, anyone in a channel can tag Claude, because in Claude Tag the identity Claude works under belongs to the channel rather than to a person. Admins have several controls. They can scope each channel's profile to the least-privileged member. On Enterprise plans, role-based access control (RBAC) lets them go further and decide which members can invoke Claude at all, so a channel governs both what the agent can reach and who can ask. Admins can also disable Claude Tag in specific channels.